Sofia is writing an internal admin console in Go that shows her company's Anthropic organization configuration in one place. She has reached the screen for compliance settings and is hunting for an ID to pass so that she can load and save them.

No ID is needed. In the Anthropic Go SDK, `client.Organization.ComplianceSettings.Get` takes only a context, with no identifier and no params, and calls GET /v1/organizations/compliance_settings. To save a change, `client.Organization.ComplianceSettings.Update` takes a context and an `anthropic.OrganizationComplianceSettingUpdateParams` body and sends POST to the same path. Both return `(*anthropic.OrganizationComplianceSettings, error)`. The params type is spelled with singular `Setting`, and the returned type with plural `Settings`.

```go
current, err := client.Organization.ComplianceSettings.Get(ctx)
if err != nil {
	return err
}

var body anthropic.OrganizationComplianceSettingUpdateParams // set the changes here
updated, err := client.Organization.ComplianceSettings.Update(ctx, body)
```